**Do I need a special "async" flag in the tool definition?**

*My video-rendering tool takes many minutes. The same Claude Messages API request uses programmatic tool calling, where Claude's code calls tools. What makes sure I can reply "running"?*

No async flag exists. A call becomes async when you answer it with a `tool_result` that has `status: "running"`. What matters here is who makes the call, because a call from Claude's code can't be async and a direct call from Claude can.

The tool's `allowed_callers` field controls that. Either leave the field out of the rendering tool's definition or set it like this:

```json
"allowed_callers": ["direct"]
```

Claude then calls the tool itself. Remember also to declare the wait tool in `tools`, which async tools require.